`callAPIWithMonitoring` is a JavaScript pattern in the REST API rate-limits reference of the Zoom plugin (partner-built/zoom-plugin in Anthropic's knowledge-work-plugins repository). After each Zoom API call it reads four response headers, logs them, and pauses for one second when under 10% of the allowed requests remain.

```javascript
async function callAPIWithMonitoring(url, options) {
  const response = await fetch(url, options);
  
  const remaining = parseInt(response.headers.get('X-RateLimit-Remaining'));
  const limit = parseInt(response.headers.get('X-RateLimit-Limit'));
  const category = response.headers.get('X-RateLimit-Category');
  const type = response.headers.get('X-RateLimit-Type');
  
  console.log(`[${category}/${type}] ${remaining}/${limit} remaining`);
  
  // Proactive throttling
  if (remaining < limit * 0.1) {  // Less than 10% remaining
    console.warn('Approaching rate limit - throttling requests');
    await sleep(1000);  // Slow down
  }
  
  return response;
}
```